A site reliability engineer has alerts that fire whenever a process ends with a non-zero status. Her team uses Claude Code's self-hosted runner, and she kept being paged when a runner started on demand and the server turned it away because there was nothing left for it to do.

Claude Code 2.1.321 changed that case. An on-demand runner that the server refuses because it is not needed now exits 0 instead of 1. The reasons covered are that the session ended, the session was paused, or the work order was superseded. On 2.1.321, her alert on non-zero exits no longer fires for these refusals. If she had a script that watched for exit code 1 to spot an unneeded runner, it needs updating, because that situation now ends with 0.